For later replay, a warehouse layout optimizer records each block of Claude's streamed replies at the moment the block opens. Its stored reasoning blocks from Claude Opus 5.6 are all hollow: no text and no signature.

In Messages API streaming, a thinking block opens with both fields empty:

```sse
event: content_block_start
data: {"type": "content_block_start", "index": 0, "content_block": {"type": "thinking", "thinking": "", "signature": ""}}
```

The content follows in `content_block_delta` events. Each `thinking_delta` adds text to the `thinking` field. Just before `content_block_stop`, a `signature_delta` delivers the signature, which the API uses to verify the block's integrity.

The recorder should append the thinking text, store the signature, and write the block only at `content_block_stop`. Whether text appears at all depends on the display setting: `"summarized"` gives a summary, while `"omitted"` leaves the `thinking` string empty and still sends the signature.